Looking at logs from an appliance-repair chatbot, a developer spots something odd. The first model had been reading the service manual from cache, yet the retry on a second model after a refusal reports the whole manual under `cache_creation_input_tokens`.

Prompt caches aren't shared between Claude models. Each model keeps its own, so the second model has to write the conversation into its cache, and a write is more expensive than a read.

Fallback credit, a Messages API beta sent as `fallback-credit-2026-07-01` on both requests, corrects the price. If the retry includes the refusal's token in `fallback_credit_token`, whatever the first model read from its cache is charged at the read price, which differs by model. The refusal itself and the retry's remaining tokens cost what they normally would. On success, the credited tokens appear under `cache_read_input_tokens`.